Deleting one scheduler and deleting all of a Zoom user's schedulers share a single scope, `user:delete:scheduler`, and the same holds for assistants with `user:delete:assistant`. This comes from the granular OAuth scopes reference in the Zoom plugin for Claude (anthropics/knowledge-work-plugins), where every scope named here exists unsuffixed, with `:admin` and with `:master`. Listing schedulers takes `user:read:list_schedulers`, listing assistants takes `user:read:list_assistants`, and adding assistants takes `user:write:assistant`.